"Not enough" context is illustrated in the Claude Academy course AI Fluency for Scientists (beta) with this prompt opening: "I'm a biologist and my work focuses on cancer." The word "cancer" could mean screening, drug discovery or bench research. Claude cannot tell which one the person has in mind, so it may not surface the most helpful information.